Progress-and-completion instructions are explicit requests that belong in prompts for multi-session agent work with Claude. There are three of them. Claude is asked to keep track of its own progress, to focus on incremental work, and to complete components efficiently before it moves on. Stating them directly is recommended for current Claude models, including Claude 4.6 and later models and Claude Haiku 4.5, when a task runs across several sessions or context windows.